**Pairing session: two developers update a Python ticket classifier**

Mira and Tomas maintain a classifier that calls Claude through Claude Models on Google Cloud (Google managed). They are switching it to Claude Models on Google Cloud (Anthropic managed), the Claude API run by Anthropic and reached through a Google Cloud project.

**Mira:** Here is what builds the client today.

```python
from anthropic import AnthropicVertex

project_id = "MY_PROJECT_ID"
region = "global"

client = AnthropicVertex(project_id=project_id, region=region)
```

**Tomas:** All of that shrinks to two lines.

```python
from anthropic import AnthropicGoogleCloud

client = AnthropicGoogleCloud()
```

**Mira:** Where did the project go?

**Tomas:** Into the environment. `AnthropicGoogleCloud` picks up the project and the workspace ID from environment variables that we set beforehand, so the constructor call is empty.

**Mira:** And `region`?

**Tomas:** Ours is `"global"`, the global endpoint. If we were on a multi-region or regional endpoint, we would have to check which location the Anthropic managed offering uses.

**Mira:** Do I rewrite the Messages API calls?

**Tomas:** No. Through the SDK they stay as written, with two exceptions: model IDs and features. We look up every feature we use in the new offering's feature support.

**Mira:** Our model string is `claude-haiku-4-5@20251001`.

**Tomas:** That changes. For a model earlier than Claude 4.6, the `@` in front of the snapshot date becomes a hyphen, so we send `claude-haiku-4-5-20251001`.

**Mira:** We also have a shell script that calls the model with cURL.

**Tomas:** That one takes more work, because no client class does the job for it. Its URL, its headers and its body all need editing.